A head of product recently let non-engineers write up their ideas with Claude. Her leadership wants an early sign that the change is working, well before any of those features ship.

Anthropic's AI-native SDLC playbook names a leading indicator for this, meaning a measure that moves early. It is the time from the first conversation to a committed intent.md, the Markdown proto-spec that starts development. The data comes from Git history on the intent home, the shared, version-controlled location for these files, which records author and timestamp.

The expectation is a large drop. The traditional cycle of eliciting and refining an idea takes multiple weeks, and with intent.md that should fall to hours. If a sales manager first talks an idea through on Tuesday morning and the file is committed that afternoon, the result matches the expected range.